**A failed test with a working key**

An admin connecting a self-hosted or regional instance to Claude Tag might see the check fail even though the key is correct. The likely reason is that the check was aimed at the service's default host, not the one typed into the form. Saving is still allowed after the failure, and Claude's credential is sent to the listed hosts and no others. The check in question is the connect form's **Test connection** button, where the form has one.